To learn which rechargeable hand warmers are well reviewed, whether a nearby store carries them, or what gifts are trending at the moment, a shopper using Claude needs it to look online. Enabling Web Search provides that. With the feature on, Claude can name particular products, look into local store availability, and draw gift ideas from recent trends and reviews. People on the new Claude experience have no toggle to switch, since Claude runs searches itself when they are useful.